**First step of a Claude Tag removal: `enabled` set to `false`**

`enabled` (`Enabled` in C# and Go) is the Slack channel setting that says whether Claude is on. Before removing a channel with the Claude Tag API (beta, Claude Enterprise organizations only), look up the channel's `slch_` ID and set this value to `false`, because the API usually refuses a removal while Claude is on. An exception applies under a restricted compliance configuration such as zero data retention: the setting can't be changed there, so only the ID is needed, and removal works with Claude on.